# Three credentials compared in the claude-quickstarts OpenShell demo

The NVIDIA OpenShell demo in anthropics/claude-quickstarts runs Claude Managed Agents sessions in sandboxes on your own host. It uses three credentials, each with a different reach.

| Credential | What it can do | Where it lives |
|---|---|---|
| Org credential (`ant auth login` or `ANTHROPIC_API_KEY`) | Runs `ant apply` and creates sessions | The sandbox host does not need it, and `start.sh` drops it from the poller's environment |
| Environment key | Claims any session queued to the environment and acts as that session's worker | On the host only: `.env`, the poller, and the first lines of `on-work.sh` |
| Session token | Issued for one session | The only credential a sandbox holds |

The session token takes a narrow path into the sandbox. It arrives in the work item's `secret`, packed with other tokens the worker has no use for. `on-work.sh`, the host script that handles each claimed item, keeps that token and drops the rest. Inside the sandbox, `ant beta:worker run` reads it through `--work-secret-file /dev/stdin`. The token never appears in a file, on a command line, in the sandbox definition stored by the OpenShell gateway, or in the worker's environment.

Relying on the session token has a consequence for skills. The demo's policy contains no route to the skills API, so the worker logs the failed download and continues, and the agent runs without its skills. Opening a route may not be enough, because the sibling `docker-memory/` demo found that the skills API refuses the session token. The README's advice is to bake the skill files into the image.